`version` may appear on either kind of entry in the `skills` array of a Claude Managed Agents (beta) agent, `"anthropic"` or `"custom"`. Its value is a specific version number or `"latest"`. The field is optional for both kinds, and an omitted value is treated as `"latest"`, so these two entries are equivalent:

```json
{"type": "anthropic", "skill_id": "pptx"}
{"type": "anthropic", "skill_id": "pptx", "version": "latest"}
```